A Security posture activity, also called an event, is an entry in the Compliance API Activity Feed about an attestation, which is a person's recorded statement of how the organization stands on a security control in claude.ai. The feed writes one when a person attests, changes an attestation or clears it. For an attestation that ends automatically, an activity is recorded only sometimes. A key needs `read:compliance_activities` or `read:org_audit` to read these entries.